A `tool_result` block is how an application answers a `tool_use` block (a tool request from Claude) on the Claude API. Its `tool_use_id` holds the `id` of the request being answered, and its `content` holds the tool's output. Every `tool_use` block gets one. The Claude Cookbook's Python example for Claude Sonnet 5.5 serializes the output with `json.dumps`:

```python
{
    "type": "tool_result",
    "tool_use_id": tool_use_block.id,
    "content": json.dumps(tool_result),
}
```